# Questions and Answers: Data and Components for Freeform Projects

These questions concern the Freeform ("Build Your Own") breakout in Anthropic's `agent-sdk-workshop` repository, where participants assemble an agent from tool categories (named groups of tools) and sub-agents.

**What form does the data take?**
It takes the form of JSON files. Every tool category expects its own file shape, so the data has to fit the categories that you enable.

**Do I have to write those files by hand?**
You can, but there is a quicker route. Find a breakout that is close to your use case, `cp` its data directory, and edit the copied files.

**I want to build an internal help desk. What should I model it on?**
The workshop describes that idea as a lighter version of customer-support, aimed at questions from employees. That description also tells you what kind of breakout to look for when you copy a data directory.

**Which tools fit a sales ops agent?**
The suggestion is `knowledge` together with `support`. The agent's purpose is customer research combined with CRM context. With two tool categories enabled, check that your JSON files match the shape each one expects.

**Can I build something that works from changelogs?**
Yes, the release notes writer idea covers that. It uses `code` tools to read changelogs and the `writer` sub-agent to polish the text.

**How do I try the agent once the data is in place?**
Run this from the repo root:

```bash
./workshop breakout freeform
```